**A test that searches for the wrong string**

Ngozi, a QA engineer at a travel booking company, wrote a check that looks for each answer sentence word for word inside the supplied document. It keeps failing on answers that are plainly correct.

Her check compares the wrong field. With Claude API citations, a response block's `text` is Claude's own wording of the claim, while the attached `cited_text` holds the original passage from the document. The Claude Cookbook's example with `claude-sonnet-5-5` shows the pair:

```json
{
  "type": "text",
  "text": "Points have an expiration period of 12 months from the date they are earned.",
  "citations": [
    {
      "type": "char_location",
      "cited_text": "Points expire 12 months after they are earned. ",
      "document_title": "Loyalty Program Details"
    }
  ]
}
```

The two sentences agree in meaning but differ in wording. Ngozi changes the test to look for `cited_text` in the document, and the app shows `text` as the answer.